**I got `"tool_use"` as the stop reason from Claude on Bedrock. Does that mean the tool already ran and I can just show the answer?**

It doesn't. On Amazon Bedrock, a Claude response whose `stopReason` is `"tool_use"` means that the model wants to call a tool. It is a request, and your application still has to carry it out.

The usual handling has three parts. Add Claude's response to the message history as an assistant message, run the tools that the response asks for, and add the results to the history as a user message. Then send the updated messages to Claude again. A conversation loop keeps repeating this for as long as the stop reason comes back as `"tool_use"`, and exits when any other value appears.